**Q: I assumed an admin always has to switch Cowork on before employees can use it. True for Team and Enterprise?**

Usually it's the reverse. On Team and Enterprise plans, Claude Cowork is on by default, and organization owners who don't want it have to disable it manually. The exception is organizations that have enabled HIPAA. In those, Cowork is off by default and stays that way until an Owner turns it on in **Organization settings > Cowork**. Your assumption holds for HIPAA-enabled organizations, while in other Team and Enterprise organizations Cowork is available without that step.